**Q: The web shop example in oncall-kit only maps the usual three, metrics, logs and paging, right?**

No, it maps seven. The fictional run1-webshop `STACK.md` in anthropics/oncall-kit binds these on-call capabilities to connections or channels: `metrics`, `logs`, `pager`, `code`, `alert-channels`, `deploys` and `incidents`.

Four of them are bound to connections: `metrics` to Grafana, `logs` to CloudWatch Logs, `pager` to Opsgenie and `code` to GitHub. The other three are bound to channels. `alert-channels` covers #payments-alerts, which is automated-only, and #checkout-oncall. `deploys` uses the #releases channel, where a release bot posts start and finish per service. `incidents` uses threads in #checkout-oncall, where humans declare an incident with a "🔴 INC:" thread.